**Q: I counted the `thinking_mismatch_allowed` entries in my responses. Is that exactly how many blocks I'd lose if the prefix check were enforced?**

Treat the count as a lower bound. In the beta Messages API, these `input_transformations` entries mark thinking blocks that failed the prefix check (the test of the conversation preceding the block) but were still shown to the model. Each block is checked on its own for this report. An actual removal also takes the rest of that turn's consecutive thinking blocks, so enforcement could remove more than you counted.

Removal isn't the only outcome either. With the check enforced, the block would have been removed or the request rejected; the relevant setting is `thinking.block_binding.prefix_mismatch_behavior`. The entries require `anthropic-beta: thinking-binding-controls-2026-08-01`.